**Widening or narrowing an accessibility-tree read**

By default, a tree read in Claude's browser use tool (`browser_toolset_20260801`) lists every visible element down to 15 levels. Three adjustments change that scope. Keeping only visible interactive elements takes `filter` set to `"interactive"`, and reaching beyond the viewport takes `filter` set to `"all"`. Stopping at a different level takes `depth`, which cannot go below 1. Reading just the subtree under one element takes `ref`. All three are optional parameters of `read_page`, which your application runs. A read that includes off-screen elements looks like this:

```json
{ "filter": "all" }
```